**"Avoiding common challenges to adoption"**

"Avoiding common challenges to adoption" is Chapter 5 of Anthropic's guide on scaling agentic coding across an organization. It opens by noting that agentic coding tools, like any technology, can't be deployed successfully in a vacuum. The chapter then gives three ways to sidestep the most common problems in a Claude Code rollout: don't fall into the "do everything" trap, overcome the context gap, and prioritize prompt engineering.